**`Anthropic-Worker-ID` at worker startup and on every poll**

`Anthropic-Worker-ID` is a request header that identifies your self-written worker whenever it polls a self-hosted environment for work in Claude Managed Agents (beta) on Claude Models on Google Cloud (Anthropic managed). When you start the worker, supply two values: the environment ID and a worker ID that no other worker uses. The worker then sends that same ID in the header on each poll. `workers_polling`, the queue stat that confirms a worker is connected, counts only the workers that send the header.